Usha Sandhu, a freelance-turned-staff illustrator at a publishing house, joined the company last month and has used a personal Claude Pro account with her work address. After her employer took over the email domain and her old account closed, she went to claude.ai, typed her work email, landed on the company login page and could go no further.

Her employer had run domain claiming, the Claude Enterprise process that closes personal Free, Pro, Max and Ultra accounts on a company's email domain. After migration, sign-in goes through the organization's single sign-on provider. Anyone missing from the organization's identity provider (IdP), the system behind that company login, cannot get into the Claude Enterprise workspace. The likely cause is that Usha was never set up in the IdP, and her IT admin is the person to contact.